# Questions and answers: spotting a good Claude skill

**What problem does a skill solve?**
People often know what works for a task but have to explain it afresh in each conversation with Claude, or edit generic output afterwards. A skill stores those standards, structures and examples once. Claude then recognizes the situation in any chat, loads the approach and follows it.

**How big does a skill have to be?**
Either end of the scale is valid. A few formatting rules can be a skill, and so can a full workflow that collects data from multiple sources, analyzes it and writes a report.

**When is the right moment to make one?**
Once you have settled how the task should be done and want Claude to do it that way consistently.

**What is the clearest sign?**
Repeating yourself. If experience has refined your method and you keep re-explaining it, package it. Examples include a weekly update organized by wins, blockers and priorities, a framework that categorizes customer feedback and surfaces priority requests, sales call preparation, and research synthesis that evaluates sources and identifies contradictions.

**Does rare work ever qualify?**
Yes, when getting started involves collecting several files or tools and coordinating requirements. A product launch skill, a market analysis skill and a board presentation skill each remove that setup, because everything is packaged and waiting when the situation returns.

**If a task needs several skills, must I name them all?**
No. Skills combine automatically when work spans more than one area of expertise.

**Who can use skills?**
Users on Free, Pro, Max, Ultra, Team and Enterprise plans, provided that Code execution and file creation is turned on.